SEP-1303, the Model Context Protocol (MCP) proposal created 2025-08-05, lists four benefits of reporting validation errors as Tool Execution Errors, which are forwarded to the model. Task completion rates rise because models self-correct without human intervention. The user experience improves, with fewer failures and faster completion. The approach draws on the skill of modern LLMs at understanding and responding to error messages. Finally, API calls are reduced, since models correct themselves on the first error and need fewer retries.